**Q: I assumed that with `computer_toolset_20260801` I'd need to switch on each action one at a time, especially zoom. Is that how it works?**

It works the other way around. In Claude's beta Messages API (`POST /v1/messages`), the computer toolset declares the computer tool family with every member enabled by default, and zoom is included. Members are the family's individual actions, such as `screenshot`, `scroll` and `left_click`.

You opt out through the entry's `configs` field, which holds per-member overrides. The model is served the family's tool, and any member that you disable via `configs` is removed from that tool's schema. This entry removes zoom and leaves the other members enabled:

```json
{
  "type": "computer_toolset_20260801",
  "configs": {"zoom": {"enabled": false}}
}
```